# Student page and teacher page: how one shared key prints twice

In the `lesson.json` file of the `k12-lesson-plan-creation` skill (anthropics/k12-teacher-skills), content used on several pages is registered once in the `shared` block under a key the author chooses. Each document pulls it in with `{"type": "from_shared", "key": "…"}`, so the pages cannot drift apart.

Alongside the identity fields that `shared` always carries (`grade`, `subject`, `duration`, `standard_code`, `standard_text`, and `curriculum`, `prerequisite_standard` and `smps[]` when applicable), a chosen key can hold a string, a single block, a list of blocks, or a faceted object:

```
{teacher: …, student: …, stimulus: [blocks]}
```

The faceted form prints differently depending on the document's audience.

| | Student page | Teacher page |
|---|---|---|
| First | The `student` facet | Any `stimulus` blocks |
| Second | Any `stimulus` blocks | The teacher facet, as plain script |
| Third | Nothing else | The student facet, as one "Students see" line |

On the student side, the order gives the task and then what it works on. When `student` is `null`, nothing prints there, and that is how oral or teacher-led tasks stay off the worksheet.

On the teacher side, the teacher reads their own script together with the exact prompt students will work from. A teacher facet written as a list of strings renders one move per line, which is the glanceable form for any script with more than two moves. Since the student text sits right beside the script, the script points to it, with wording such as "read the story in the box aloud", and does not quote it a second time.